Higgsfield AI can build campaign content from a product image or a URL, turning either one into video ads and social content. Its Claude Marketplace listing adds that users can make variations for different audiences and channels. The platform is an AI creative production tool for marketing teams, agencies, and filmmakers.